**Auditing beta headers before adopting the computer use toolset**

*Our client attaches `fine-grained-tool-streaming-2025-05-14` to every call. Anything to watch for as we move computer use to Claude Haiku 5.5?*

Yes, that global header will break those calls. Once `tools` contains a toolset entry such as `computer_toolset_20260801`, a request that also sends the `fine-grained-tool-streaming-2025-05-14` beta header returns a 400 error. Remove the header from these requests and opt in per tool instead. Add this field to each user-defined tool (one that you define yourself) that needs fine-grained streaming:

```json
"eager_input_streaming": true
```

While you're reviewing headers, remove `computer-use-2025-01-24` as well, since the move to the toolset on Claude Haiku 5.5 drops it.